**`get-key-policy` and `get-iam-policy` side by side**

`aws kms get-key-policy` and `gcloud kms keys get-iam-policy` show what access a customer-managed encryption key (CMEK) grants, which helps when Anthropic's verification of the key fails. The first prints an AWS KMS key policy:

```bash
aws kms get-key-policy \
  --region <REGION> \
  --key-id <KEY_ARN> \
  --policy-name default
```

The second checks the grant on a Google Cloud KMS key:

```bash
gcloud kms keys get-iam-policy <your-key-name> \
  --project=<your-project-id> \
  --location=<region> \
  --keyring=<your-keyring-name>
```

Replace each angle-bracket placeholder with your own value.